**The fallback credit token error that isn't a 400**

Sometimes the Claude API is unable, for the moment, to check the credit token on a retry. Such tokens come from fallback credit (beta `fallback-credit-2026-07-01`), which prevents a second caching charge when a refused request moves to another model. An error handler that looks only for status 400 and `invalid_request_error` catches the other token errors but misses this case, which uses status 529 and type `overloaded_error`. It shares the usual `fallback_credit_token:` prefix:

```text
fallback_credit_token: redemption temporarily unavailable
```